**Comparison: current, forecast and historical tools in Vaisala Xweather**

The Claude marketplace on claude.com lists a plugin called Vaisala Xweather, which offers weather intelligence for analysis and planning in three time frames: real-time, forecast and historical. Many of its tool names carry the time frame in the name itself, as `current`, `forecast` or `historical`. The table compares the three groups by subject, using four of the current-conditions tools, all four forecast tools and all three historical tools.

| Subject | Current | Forecast | Historical |
|---|---|---|---|
| General weather | `xweather_get_current_weather` | `xweather_get_forecast_weather` | |
| Air quality | `xweather_get_current_airquality` | `xweather_get_forecast_airquality` | |
| Weather impacts | `xweather_get_current_weather_impacts` | | |
| Active alerts | `xweather_get_current_active_weather_alerts` | | |
| Hail | | `xweather_get_forecast_hail_threats` | `xweather_get_historical_hail` |
| Precipitation timing | | `xweather_get_forecast_precipitation_timing` | |
| Lightning strikes | | | `xweather_get_historical_lightning_strikes` |
| Tropical cyclones | | | `xweather_get_historical_tropical_cyclones` |

General weather and air quality each appear in both the current and the forecast columns. Hail links the other two columns, with one tool named for forecast hail threats and another for historical hail. Precipitation timing appears only among the forecast names, and lightning strikes appear only among the historical names. The current column is a selection, since the plugin has further tools with `current` in their names.